**I'm new to scripting Claude Code. When I run it with `-p`, can something else decide whether an action is okay, so that I'm not the one reviewing everything?**

Use auto mode. Adding `--permission-mode auto` to a `claude -p` command (Claude Code's non-interactive mode) hands the review of most actions to a classifier, which does the checking in your place. The word "most" matters here, because the classifier doesn't cover every action.

```bash
claude -p "Run the test suite and fix any failures" --permission-mode auto
```

The `--permission-mode` flag sets the baseline for the whole session, and `auto` is one of several values it takes, alongside modes such as `dontAsk` and `acceptEdits`.